The Marketplace API reference in the Zoom plugin for Claude (`marketplace-apps.md`, in Anthropic's knowledge-work-plugins repository) states its own role: it is meant for endpoint discovery and inventory. It assigns a different job to the `examples/` folder of the same `rest-api` skill, which it refers to as `../examples/`. That folder is for orchestration patterns, and the reference says not to treat it as the canonical place to take path names from.